**Q: My Zoom bot is built with development credentials. I suspect those won't get it into meetings outside my own account. Is that so?**

That is so, according to the bot-authentication reference in the partner-built Zoom plugin (anthropics/knowledge-work-plugins). It says Meeting SDK development credentials only work for your own account, and it lists using them for external meetings as a common mistake.

The fix it gives is to get production credentials, which involve a 4-6 week review. Separately from the credentials, the reference says that external meetings require a ZAK (Zoom Access Key) or OBF (On-Behalf-Of) token starting February 23, 2026.